**Session event history**

The event history of a managed agent session on Claude Platform is stored on the server. A session is a single run of an agent, and its events are the messages flowing in and out, such as tool calls, results and replies. Because the history is kept, an app can recover from a dropped connection in three steps: open a new stream, list the past events to see what was missed, and skip any live event that the list already returned.